Undocumented response properties are fields that the Claude API returns but the Anthropic TypeScript SDK's types don't describe. The SDK neither validates nor removes them, so they stay on the response object. Read one by casting the object to the required type, or by adding `// @ts-expect-error`. In this example, `baz` stands in for such a property.

```typescript
const message = await client.messages.create({
  max_tokens: 1024,
  messages: [{ role: "user", content: "Hello, Claude" }],
  model: "claude-opus-5-6"
});

// @ts-expect-error baz is a placeholder for an undocumented property
console.log(message.baz);
```